Finishing the instructions on the cloud side does not finish a cloud account link for user profiles. After someone with the ability to manage IAM in the AWS account or Google Cloud project has followed what Anthropic's Verification Portal asked for, verification remains, and it falls to the same admin or owner who began the link. That person returns to the portal to complete it. A platform knows the work is done from the label beside the account or project, which reads **Linked**.